**What makes a Google Cloud runtime eligible to call the Claude API with its Google identity? We haven't picked where to host yet.**

Eligibility comes from access to the instance metadata server. Any Google Cloud compute environment that can reach it can request a Google-signed identity token for the service account attached to the workload, and Workload Identity Federation (WIF) lets the workload trade that token for Claude API access.

These environments include:

- Cloud Run
- Cloud Functions
- App Engine
- Compute Engine (GCE)
- Google Kubernetes Engine (GKE) with Workload Identity

Note the qualifier on the last item: a GKE cluster gets Google-signed tokens through Workload Identity. Whichever host you choose, the token's issuer is `https://accounts.google.com`, and the workload needs a user-managed Google service account.